**Q: I went through the artifact list in my Claude export, and several that I made in chats back in spring 2026 are missing. What's supposed to be on that list?**

Those are legacy artifacts, meaning ones made in a chat before September 16, 2026, and the list leaves them out. Deleted artifacts are omitted too. For a legacy artifact, look in the chat where it was made, because its text is usually there.

For the artifacts it does cover, a Claude data export gives a link to each one. Entries can also carry details such as the title, description, type, dates, view counts, and the number of people the artifact is shared with.